After scoring a batch of rulebook summaries, the developer at a board-game café looks at her results file: one column for the input, one for Claude's summary, one for the grade. The owner asks what the run cost and whether the low grades came from summaries that were cut off. The file can't say.

An eval report derives cost and flags truncation from three fields that the runner, the script that sends each case through the app, must record for every case:

- `model`
- `usage`
- `stop_reason`

Without them the report can do neither job. She should extend the runner to save all three beside each output. If her app reaches Claude through a streaming proxy or wrapper that doesn't surface those fields, a small additive change to its final event makes them available.